Operators at a bike-share scheme fix the rebalancing agent's station notes from a dashboard while sessions are running. Sometimes an operator's save wipes out a line the agent added seconds earlier. The developer's homemade lock only guards the dashboard.

Claude Managed Agents memory stores (beta) support optimistic concurrency for this: send a `content_sha256` precondition with the update. The edit applies only if the hash of the stored content still equals the hash that was read. On a mismatch, read the memory again and retry against its fresh state. In Python, with `store`, the memory `mem` and the operator's `new_text`:

```python
current = client.beta.memory_stores.memories.retrieve(mem.id, memory_store_id=store.id)
client.beta.memory_stores.memories.update(
    memory_id=mem.id,
    memory_store_id=store.id,
    content=new_text,
    precondition={"type": "content_sha256", "content_sha256": current.content_sha256},
)
```

Read when the operator opens the note, so the hash matches the text they edited.